**`aqua`: entry point and router**

`aqua` is the component of the Aqua plugin for Claude that shares the plugin's name. The marketplace listing calls it "the entry point and router for a staged project workflow", that workflow being AQUA, or AI-powered Quality & Unified Application Engineering. It is meant for use when the user says "aqua" or wants to start a new project from an idea. Those two triggers are not the full set, as it is intended for other cases too.